With a new yoga class starting next month, a studio owner needs a promotional graphic and has nothing existing to adapt. She has been drafting the class description with Claude and asks whether a fresh Canva design could come out of the same place.

It can, through the Canva connector for Claude. The connector includes a tool named `generate-design` for generating new Canva designs. Alongside it is `get-design-generation-job`, whose name refers to getting a design generation job. These two are the generation tools among the connector's 17. Its listing in the Claude marketplace makes the same point in prose, saying that users can "even generate new Canva designs directly from Claude." To begin, she visits claude.com/marketplace/plugins/canva-connector and selects "Add to Claude," which opens in a new tab.